**Project-to-skill conversion in Claude Desktop for Claude for Government: what Claude does**

Converting a shared project into a skill runs as a short conversation in Claude Desktop connected to Claude for Government. Claude lists the project's steps, rules, and files and asks questions, and the user says what to keep. Passwords and private details should not be typed into those answers. Claude then writes the skill as a file and suggests test requests. Selecting the Save button on the file keeps it.